To check whether an OpenSSH client from outside Microsoft is new enough for Claude Desktop's SSH remote sessions on Windows, open a Command Prompt window and run it with the `-V` flag, for example `"C:\Program Files\Git\usr\bin\ssh.exe" -V`. Whether the client is installed under Program Files or per user, it has to accept the options Claude Desktop passes to it, as a current Git for Windows does, and it has to report OpenSSH 8.5 or later.